A correctly restricted pod for Claude Code's self-hosted Agent Proxy shows both successes and failures. From its container, connections to the Kubernetes API, to any address of the pod's own node, and to a sample host in every blocked range must fail. A pod from another namespace must also fail to reach the proxy's Service on port 8443, while a runner pod succeeds there. Running `doctor` in the proxy's container must produce a passing `API:` line. Together, these results, gathered after the pod becomes ready, verify the proxy's NetworkPolicy.